Claude Desktop on third-party (3P) has two ways to learn where an organization's identity provider handles sign-in. One is to name the two HTTPS endpoints directly, as the pair `authorizationUrl` and `tokenUrl`, which the app uses together when no issuer is set. The other relies on OIDC discovery: take the provider's discovery URL, remove `/.well-known/openid-configuration`, and add a trailing slash when the discovery document's own issuer value has one. The result goes in the `issuer` attribute of `inferenceIdpOidc`, an object available since version 2.7032.0.